**I'm drawing our architecture for Claude Platform on AWS and have one box labeled "region" for the endpoint, the CloudTrail logs and the model itself. A colleague says that's wrong. Why?**

Your colleague is right, because two separate settings are hiding in that box. The AWS region that the workspace is bound to decides which gateway endpoint your client calls. It also scopes the AWS-side resources, namely IAM, CloudTrail and billing.

Where the model runs is a different matter, called the inference geography. You set it with the `inference_geo` parameter on each request (Claude 4.6 and later models only) or with a workspace default, `default_inference_geo`. The options are US, at a 1.1x pricing multiplier, and Global, at standard pricing. A workspace in `us-west-2` with neither setting sends its requests as `global`, so they can run in any Anthropic-operated data center.